**Why stating the job alone falls short**

It is tempting to state a tool's job and stop there. Claude also needs to know which situations make the tool the right choice, which ones call for a different tool or no tool, and which limits are hidden from it, for example data missing from the tool's results. The job, the right time to use it, and the things it can't do are the three items that a good MCP tool description gives Claude when it weighs the tools on an MCP server against a request.